**Confirming that sensitivity label blocking works**

After adding blocked Microsoft Purview labels to the local Microsoft 365 connector, wait for them to apply. Claude Desktop 20.24353.0 or later picks them up without a restart when it next checks its configuration, while older versions must be restarted. Then have Claude try two files: it should fail on the one carrying a listed label and succeed on the other. To verify the count, open `mcp-server-office365-builtin.log` in Claude Desktop's logs directory and compare your list with `"labelCount"` on the `"event":"local_label_policy_loaded"` line.